Aisha logs every request her agent makes to leave the sandbox. The logging lives in her `canUseTool` handler, the function passed to `query()` in the TypeScript Agent SDK that allows or denies tool calls. One morning she finds that a `curl` command ran outside the sandbox and her log has no line for it.

This is expected behavior. With `allowUnsandboxedCommands` enabled, the model requests unsandboxed execution by setting `dangerouslyDisableSandbox: true` in the tool input. Claude Code evaluates permissions for these requests, and some of them skip `canUseTool`. One example is a command that an allow rule approves, such as:

```
Bash(curl *)
```

Aisha has that rule, so Claude Code approved the command without calling her handler. Her log records only the requests the handler receives, and she reviews her allow rules with that in mind, since unsandboxed commands have full system access.